**Q: AWS Console or Claude Console: which one handles workspace changes on Claude Platform on AWS, and which one handles encryption keys?**

Workspaces can be handled in either. The AWS Console lets you create, update or archive a workspace. The Claude Console offers those same three operations, provided your user has the Admin role. For encryption keys, the Claude Console lets you register a key and attach it.

These are alternatives to the Admin API, which remains available when you prefer to script the work. Creating a workspace by API is `POST /v1/organizations/workspaces` with the IAM action `CreateWorkspace`, and registering a key is `POST /v1/organizations/external_keys` with `RegisterKey`.